An archived environment, an archived agent, a vault that cannot be found, or rate limiting on sessions can each stop a deployment trigger in Claude Managed Agents (beta) from yielding a session. The failed attempt's `deployment_run` record names the cause in `error.type`. For those four cases, the values are `environment_archived_error`, `agent_archived_error`, `vault_not_found_error` and `session_rate_limited_error` respectively, and other values may also occur.